**Splitting a Python deployment at the sandbox boundary**

Claiming a session and running it can happen in separate processes when each Claude Managed Agents (beta) session gets its own self-hosted sandbox. Claiming uses the environment key and stays on the host. Running happens in the sandbox, where the work item's secret, delivered as `ANTHROPIC_WORK_SECRET`, is the credential. Between the two sits your launcher, which sends that secret across while withholding both the environment key and your API key. In the Python SDK, the claiming side is `client.beta.environments.work.poller()`. The running side is `EnvironmentWorker.handle_item()`, on a client built with no arguments:

```python
async with AsyncAnthropic() as client:
    worker = EnvironmentWorker(client, workdir="/workspace")
    task = asyncio.create_task(worker.handle_item())
```